Searching a vault for precedent, documents or items is covered by five tools in one Claude marketplace plugin. Precedent lookups are `find_precedent_in_vault` and `find_similar_precedent_in_vault`. Lookups by name are `find_document_in_vault_by_name` and `find_items_by_name_in_vault`, and `find_similar_items_in_vault` is named for finding similar items. The plugin offering these vault search tools is Definely, described as structured contract review tools for legal teams.